**`workspaces.update` with `human_review` enabled (Python)**

`client.beta.organization.workspaces.update` is the Python SDK call that detaches a customer-owned Amazon S3 bucket under Enterprise Frontier Safeguards (EFS, in beta). Because Anthropic might refuse a detach after which Anthropic Human Review stays off, the call can include `human_review` with type `enabled`, which switches that review back on.

```python
import anthropic

client = anthropic.Anthropic()

workspace = client.beta.organization.workspaces.update(
    "wrkspc_01JwQvzr7rXLA5AGx3HKfFUJ",
    inference_data_privacy={
        "safeguards_storage": {"type": "internal"},
        "human_review": {"type": "enabled"},
    },
    betas=["efs-2026-10-01"],
)
```